Priya administers Claude Code for a small agency and has three requests on her desk: stop Claude from running the deployment workflows, let it delegate to one particular kind of helper, and let it fetch pages from one website. She knows permission rules look like `ToolName(specifier)` but not what belongs in the parentheses.

The specifier depends on the tool:

```text
Skill(deploy *)
Agent(Explore)
WebFetch(domain:example.com)
```

`Skill(deploy *)` matches by skill name; a skill is a reusable prompt-based workflow that runs through the `Skill` tool. `Agent(Explore)` matches by subagent type; a subagent is a helper that the `Agent` tool spawns with its own context window. `WebFetch(domain:example.com)` matches by domain for the tool that fetches content from a URL.

Priya places the first rule in `permissions.deny` and the other two in `permissions.allow`, using her own skill name, subagent type and domain.